`client.files.upload` in the Anthropic Python SDK uploads a file through the Files API, and it can store the rubric (markdown scoring criteria) for a Claude Managed Agents outcome, a beta feature. An uploaded rubric can be reused across sessions. The returned `id` becomes the `file_id` of a file-type rubric on the `user.define_outcome` event.

```python
from pathlib import Path
from anthropic import Anthropic

client = Anthropic()
rubric = client.files.upload(file=Path("/tmp/rubric.md"))
file_rubric = {"type": "file", "file_id": rubric.id}
```